About the nested objects, a developer for a music-licensing marketplace made two assumptions: copy them unchanged when present, and fill them with blank members when missing. Her checks of Anthropic's access records fail in both cases.

The Access Transparency transparency log (beta, Compliance API) hashes each event as a leaf with stricter shapes. When the Activity Feed's event carries them, `actor` has exactly `type` and `email_address`, and `resource_details` has exactly `type`, `id`, and `parent`. Both `actor.email_address` and `resource_details.parent` are always `null`, even if `parent` was not served. So `{ "type": "message", "id": "msg_01HXAMPLE12345678" }` becomes:

```json
{"id":"msg_01HXAMPLE12345678","parent":null,"type":"message"}
```

When the event omits the object or serves `null`, the leaf holds a bare `null`, as in `"resource_details":null`, and never an object of `null` members. This case is common, since many access events have no `resource_details`.